Owners who do not want to pay for an AI subscription can still finish every activity in Claude Academy's "AI Fluency for small businesses", since none of them depends on a paid plan. The course does need a language model for practice, and one option costs nothing: visiting claude.ai and signing up for a free Claude account.